**Could we restrict which models our staff use, checked on each request? I assumed the hook feature was just a content scanner.**

You can do that. Inference hooks, available to Claude Enterprise organizations, call your AI security server before inference and wait for its allow or deny verdict, and the logic behind that verdict is yours. Building your own rules into the server makes it a policy engine. A model allowlist is one example of such a rule. Project-scoped restrictions and working-hours controls are two others.

When a request breaks a rule, the server denies it and the request never reaches the model. The user sees the reason your server supplied in the verdict's `deny_reason` field, followed by your administrators' standing message or a built-in default.